To learn which customer-managed encryption key a Claude Platform organization webhook event (beta) is about, look for the value beginning with `ekey_`. It sits in `data.id`, not in the top-level `id`, which holds a `whe_` value. The `data` portion of a failure event looks like this:

```json
"data": {
  "type": "external_key.failed",
  "id": "ekey_011CZkZFr7KpXc4nMgSvQh3w",
  "organization_id": "org_011CZkZBj9RsYd3wNcHvKq6t"
}
```

Because one key can serve multiple workspaces, a handler won't find a workspace named here. The enclosing object adds `"type": "event"` and `created_at`.